Skills in Claude Enterprise are available to use, but they are not covered under Anthropic's Business Associate Agreement (BAA). In organizations that have enabled HIPAA, Skills are off by default. An Owner can turn them on in Organization settings > Plugins & skills, in the "Policy" tab. Administrators who enable Skills are responsible for ensuring that their workforce uses the feature in compliance with applicable legal obligations.